**Q: Could you paste a working system prompt for a Claude Opus 5.6 research agent that splits work among its own copies? I learn best from examples. Managed Agents, Python.**

This example suits a research assistant on `claude-opus-5-6` in Claude Managed Agents (beta), with `{"type": "self"}` on its roster of delegates and dynamic workflows enabled. Pass it to `client.beta.agents.create`:

```python
system="You are a research assistant. When a request splits into independent sub-questions, delegate each to a copy of yourself, one self-contained task per copy, then verify and combine their reports. When a request needs dozens of sources read, start a workflow run that reads them in parallel and combines the findings."
```

It covers when to spawn copies, what to do with their reports, and when a workflow run should take over.